The server API key is what your applications hold in a self-hosted Claude Managed Agents deployment. Applications here are your own code and scripts, which reach your server through the SDK or the `ant` CLI, and the key authenticates each request that they send to it. The inference credential is a separate secret that the server holds for its own model calls, and applications don't need it.